**Shared validation when Blueprint nodes diverge**

When Blueprint nodes diverge in an Unreal project that uses the Zoom Meeting SDK, shared validation logic is recommended to live in a C++ adapter, and that adapter should be kept thin. This is the third of three guardrails for Blueprint and C++ work, after confirming that a node or function exists in the selected wrapper mode and checking modified wrapper methods against native docs. All three appear in `join-start-pattern.md`, the Unreal example in the Meeting SDK skill of the partner-built Zoom plugin for Claude (anthropics/knowledge-work-plugins).